A beekeeping advice app shows a spinner labeled "finding out why" whenever a declined question comes back with no reason attached, and its developer assumes the reason gets filled in later. The spinner never stops.

In a Claude API refusal, the `stop_details` object carries `category` and `explanation`. When the refusal maps to no named category, both are `null`:

```json
{
  "stop_reason": "refusal",
  "stop_details": { "category": null, "explanation": null }
}
```

This excerpt shows final values and not placeholders, so there is nothing to wait for. The app should drop the spinner and show its own generic message.

The two fields have different jobs. `category` is meant for code, which should include a default branch that accepts values it doesn't recognize. `explanation` is for display only and shouldn't be parsed. Neither field detects the refusal; `stop_reason` does.